**Q: We have a telemetry destination that's currently disabled. My understanding is that I can test it in the beta Claude API without switching it on or disturbing its health status. Do I have that right?**

You do. A disabled destination can be tested with the beta Claude API's Test a Telemetry Destination endpoint, which sends one test span named `anthropic.test` to the organization's registered OpenTelemetry destination:

```
POST /v1/organizations/telemetry_destinations/{destination_id}/test
```

Running the test leaves the destination as it was. Its configuration, its `state` and its `delivery_health` do not change, so a disabled destination stays disabled after the test, and the test's outcome doesn't alter `delivery_health`.